**Q: We already score whether a request got done, and we also have a rubric for the final reply. Which one does the single-agent-loop-kit compare on?**

The first one. The Baseline step in Anthropic's single-agent-loop-kit, which scores a multi-agent system before any redesign, says to use an end-to-end task-completion eval (did the request actually get done) as the main metric. Your rubric on the final answer gets used too, and the step calls it a good starting point for answer quality. The choice is still put to you: if Claude finds an end-to-end eval, the skill has it ask which eval is the main metric, and that has to be settled before any money is spent.